**Q: Which JSON library comes along when I add the Anthropic Java SDK, and does it have to be that exact version?**

The SDK uses Jackson to serialize and deserialize JSON, and its default dependency is Jackson 2.19.4. You aren't tied to that exact release, because the SDK is compatible with Jackson 2.13.4 or higher. A project on 2.13.4 is inside the compatible range, while anything older is outside it.

Compatible doesn't mean free of bugs, though. Older Jackson versions have bugs that can affect the SDK, and the SDK doesn't work around all of them. If one of those bugs affects your application, the expected fix is for you to upgrade Jackson.